**Where OIDC token exchange attempts are recorded**

When a federated workload identity tries to trade an OIDC token for Anthropic API credentials, the attempt is recorded in the Compliance API activity feed. An OAuth app that tries to authenticate using a token issued by its identity provider is recorded under the same type. Both cases share the activity type `platform_federated_authentication`, so one filter value retrieves them together:

```
GET /v1/compliance/activities?activity_types[]=platform_federated_authentication
```